A developer opening a support escalation about a failed Compliance API call needs one value from the response headers: `request-id`. That header is one of three parts of every Compliance API error. The other two are a status code outside the 2xx range and a JSON body in which an object named `error` carries a `type` field and a `message` field. This layout is not special to the Compliance API; it is the standard format for Claude API errors.